Self-hosting and a legacy zero data retention (Legacy ZDR) arrangement must both be in place before agents run through `/v1/agents`, `/v1/sessions` and `/v1/environments` on Claude Platform are ZDR eligible. Every other way of using these endpoints is outside ZDR. HIPAA readiness has no matching exception, since none of the product's sub-features is HIPAA eligible. The product behind these endpoints is Claude Managed Agents.